**Q: I assumed `identity_settings_changed` on the Claude Desktop configuration event was only about the inference provider. Why is an MCP server path showing up in it?**

The field reaches beyond inference. In the Compliance API's `claude_desktop_deployment_configuration_updated` activity (from `GET /v1/compliance/activities`), `identity_settings_changed` also covers managed MCP servers, the ones set in the organization's Claude Desktop deployment configuration: which preset a managed server is, and its search provider, tenant, client, cloud and scope. A tenant change, for example, is listed as `mcp.managedServers["<server name>"].tenantId`. The claude.ai import client id is covered too, under the path `claudeAiImport.oauthClientId`. Each entry means the update added, changed or removed that setting's value, and only the path is given, never the value.